A help desk technician named Marcus keeps getting tickets saying that Claude Code "couldn't get the company settings." Each user's screenshot looks slightly different, and he wants a quick way to sort them.

The clue is in parentheses. Claude Code's "Remote managed settings failed to load" warning, shown when a session can't fetch or apply the organization's server-managed settings, includes a parenthesized cause that names what failed. Examples are `network error`, `request timed out` and `authentication rejected (401)`. Marcus can ask each user to copy that text into the ticket. For a network cause, the user checks that the machine can reach `api.anthropic.com`. For an authentication cause such as the 401 rejection, the user checks the sign-in by running `/status` in Claude Code.